Meeting even one disqualifying characteristic at baseline keeps a person out of a study, and a protocol should say so in a statement before listing each such characteristic. These characteristics, which make an individual ineligible to participate, are called exclusion criteria. The statement and the list belong in Section 5.2 Exclusion Criteria of the NIH-FDA clinical trial protocol template for Phase 2 and 3 trials, which Anthropic's clinical-trial-protocol skill in the anthropics/healthcare repository includes.